Composer is the dependency manager used by anthropics/anthropic-sdk-php, the GitHub repository of the Anthropic SDK for PHP. A contributor sets up the repository with Composer's install command:

```sh
$ composer install
```

The repository also includes a bootstrap script, which its CONTRIBUTING.md offers as an alternative way to do the setup:

```sh
$ ./scripts/bootstrap
```